When a service needs the organization-level limits for just one Claude model, it doesn't have to list every rate limit group and search through them. The Rate Limits API, part of the Admin API, can do the lookup and send back only the entry whose group includes that model. Either a model ID or an alias works as the search value, which is passed in the `model` query parameter. Here it is in the Python SDK:

```python
client = anthropic.Anthropic()

for entry in client.organization.rate_limits.list(model="claude-opus-5-6"):
    print(entry.group.type, entry.models)
```